**Need to hook a real database up to a Claude Managed Agents agent. Any example?**

The Claude Cookbooks have one for MongoDB: `CMA_with_mongodb_atlas.ipynb`, in the `managed_agents` folder of the anthropics/claude-cookbooks repository. It is the consolidated cookbook for giving an agent on Claude Managed Agents (CMA, Anthropic's hosted agent runtime) a real database, used for retrieval, for graph traversal and as the agent's system of record. The notebook covers three ways to connect MongoDB to the agent: a host-side custom tool, a self-hosted sandbox and self-hosted MCP. For each of those paths it also explains where the database credential lives.